**Writing a status legend for our tunnels. Are these definitions right?**

*For Claude Enterprise MCP tunnels I wrote: "Ready = client online" and "Needs certificate = warning, traffic still flows."*

Both need correcting. **Ready** on the tunnel's page in claude.ai says nothing about whether the tunnel client is connected, so that connection has to be checked separately.

**Needs certificate** is a full stop for traffic. For the whole time the page shows it, Claude sends no requests to that tunnel.

A more accurate legend would read: "Ready: not evidence of a client connection" and "Needs certificate: no requests from Claude until the tunnel has a certificate." Both statuses matter when a connector fails to add or shows no tools.